**Destroying `anthropic_beta_claude_tag_slack_workspace`**

`anthropic_beta_claude_tag_slack_workspace` is the Terraform resource that manages a Slack workspace's Claude Tag settings. Destroying it keeps both the workspace and its settings. The channel resource, `anthropic_beta_claude_tag_slack_channel`, behaves differently: destroying that one removes the channel from Claude Tag. Both resources belong to Anthropic's Terraform provider and call the Claude Tag API, a beta for Claude Enterprise organizations only.